Beatriz, a museum archivist, sends Claude several transcribed letters at once. She has been typing a label and a background note at the top of each transcript, which mixes her words with the historical text, and she'd like citations turned on too.

A `document` content block in the beta Claude Messages API (`POST /v1/messages`) has separate optional fields for this. `title` takes 1 to 500 characters, `context` takes a string of at least 1 character, and `citations` is a config object with an `enabled` boolean.

```json
{
  "type": "document",
  "source": {"type": "text", "media_type": "text/plain", "data": "My dear sister, the harvest was poor."},
  "title": "Letter 14",
  "context": "Written from the family farm.",
  "citations": {"enabled": true}
}
```

For a letter without background, she omits `context` instead of sending an empty string.